Under Linked billing, each customer pays for the Claude usage inside a developer's product through the customer's own Claude organization. The customer approves the developer's OAuth app, and Anthropic can then bill that organization for requests that the product's back end makes for the customer. One condition applies to the customer: their Claude organization has to pay Anthropic directly. Linked billing is powered by Claude Platform OAuth, which is in beta and might not be suitable for production use.